Having finished a formatter for website-rule changes, a developer at a recording-studio booking service is asked to cover the stored logins that Claude uses from Slack too. He starts copying the module.

No copy is needed. In Claude Tag's Activity Feed event names, a proxy rule is either a domain entry or the hosts and paths that get a Bundle credential, and rule events have the same fields for both:

```python
RULE_FIELDS = ["hosts", "ports", "methods", "hosts_truncated",
               "ports_truncated", "path_pattern_count", "action"]
```

Adding a credential records `ccr_agent_proxy_rule_created`, and changing its hosts or paths records `ccr_agent_proxy_rule_updated`, so one Python formatter handles both kinds. Neither kind includes secrets or path text. Separate events, such as `ccr_agent_proxy_credential_updated` with its `updated_fields`, need their own handling. The Claude Tag API is in beta for Claude Enterprise organizations only.